You vault a Notion key for Claude Managed Agents, allow it for `api.notion.com`, and the agent's calls still fail. Look at the environment next. The agent has to be able to reach the domain at that level, through `unrestricted` networking or an entry in the environment's own `allowed_hosts`. The reverse gap breaks the call too: a domain the environment permits but the credential omits also makes the secret-substituted request fail. The list you filled in, `networking.allowed_hosts` on the `environment_variable` credential, only selects the requests that use the secret.